**`ant auth login` doesn't apply on Anthropic-managed Google Cloud**

`ant auth login` is not the sign-in command when the `ant` CLI targets Claude Models on Google Cloud (Anthropic managed), the Anthropic-operated Claude API accessed with Google credentials. The sign-in there is `gcloud auth application-default login`. With the project and workspace ID set, `ant auth status` should then name `Google Cloud` as the active credential. Run this on the latest `ant`, 1.43.0 or later.

```bash
gcloud auth application-default login
ant auth status
```